**Q: Who's responsible for moving a refused Claude request to another model, my code or the API? I keep seeing both described and assumed one must be wrong.**

Neither description is wrong, because Claude Platform supports both approaches. In the first, your code does the work: it detects the refusal and resends the request to a second model. In the second, called server-side fallback, another model takes over the response on the server's side. Each has a worked example. "Retrying a refused request on another model" shows the do-it-yourself route, and "Streaming a response with server-side fallback" shows the server-side route with a streamed response.